**Our web app uses pushed authorization requests for Sign in with Claude. Can the mobile app do the same? It's a confidential client.**

No, put the authorization values in the URL. A pushed authorization request (PAR) sends the values to `auth.claude.com` with the client assertion, a short-lived JWT that authenticates a confidential client, and your mobile app doesn't hold it.

With Sign in with Claude (beta) on a device, the app starts the sign-in, receives the callback, and checks `state` and `iss`. It then sends four values to your back end: the code, the code verifier, `nonce` and the redirect URI. The back end exchanges the code, validates the ID token, and creates or links the account. Return your session in the response body, not as a cookie.